A travel startup's chat window assumed that every piece of a streamed reply was either prose or a tool call. It crashed the day Mateo's team added web search.

In the beta Claude Messages API, the `content_block` field of a `content_block_start` stream event can hold any of 18 kinds of block:

- text, thinking and redacted thinking
- tool use and server tool use
- web search result, web fetch result, advisor tool result and tool search result
- code execution result, bash code execution result and text editor code execution result
- MCP tool use, MCP tool result and MCP tool listing
- container upload, compaction and fallback

Mateo's handler covered two of the 18. He rewrites it to check which kind of block has started, for example `BetaTextBlock` or `BetaWebSearchToolResultBlock`, before deciding how to render it.